**My script created a session on our Claude Code self-hosted environment. For the second message, do I use `--environment` with `--resume`?**

No, `--environment` can't be combined with `--resume`. Send the follow-up with `--cloud` and the session ID, then check the JSON result:

```bash
followup_json=$(claude -p "$TURN2" --cloud "$SESSION_ID" --output-format json < /dev/null)
jq -e '.ok == true' <<<"$followup_json" >/dev/null
```

`TURN2` is the follow-up text and `SESSION_ID` is the ID returned when the session was created. The command posts a user event to the existing session and exits, so your script still has to wait for Claude's reply separately, for example in the file that the runner's Stop hook writes. The call authenticates with a claude.ai OAuth token, not an API key. Self-hosted environments are in public beta on Team and Enterprise plans.